Should the order database's address be opened to a support agent for a bicycle-parts store? The agent reads a ticket, checks the order, consults the help center and drafts an answer, so the developer starts a list with both the database and the help site.

Only one of them is needed. On Claude Managed Agents (beta), a lookup that your own application runs requires no host in the environment's `allowed_hosts`. The help center does need an entry, because the agent reads it with the `web_fetch` tool. With the Python SDK, the cloud environment becomes:

```python
environment = client.beta.environments.create(
    name="support-agent",
    config={
        "type": "cloud",
        "networking": {
            "type": "limited",
            "allowed_hosts": ["help.example.com"],
        },
    },
)
```

The `limited` type restricts the sandbox to the listed hosts, and the store's application handles the order lookup without the database appearing there.